**`environment_key` is passed twice in the Python poller**

`environment_key`, read from `ANTHROPIC_ENVIRONMENT_KEY` on the host, goes to two places in the Python SDK poller pattern for self-hosted Claude Managed Agents (beta): the `auth_token` of `AsyncAnthropic` and the poller's own argument.

```python
environment_key = os.environ["ANTHROPIC_ENVIRONMENT_KEY"]
environment_id = os.environ["ANTHROPIC_ENVIRONMENT_ID"]
async with AsyncAnthropic(auth_token=environment_key) as client:
    async for work in client.beta.environments.work.poller(
        environment_id=environment_id,
        environment_key=environment_key,
        auto_stop=False,
    ):
        await launch_container(work)
```

Here `launch_container` is your function that starts a sandbox for the claimed item. Both uses of the key happen on the host, and it is never forwarded into that sandbox.